Where a breakdown diagnosis lands in the morning production report depends on one field with three possible states. A true `safety_flagged` puts the record at the head of the report, following the lockout check's lines and ahead of the minutes and frequency rankings of downtime. False makes it an ordinary downtime log row. Absence blocks it, and absence must never be treated as false. The check covers each record where `source_system` is `breakdown_diagnosis`, and it is required by the `daily-production-report` skill in Anthropic's Claude for Manufacturing plugin.